**Why would picking a different Claude model or effort level have anything to do with prompt caching? My prompt text stays identical across those tests.**

Two scoping facts connect them. First, the cache is per-model. Second, on the Claude Messages API the top-level effort shapes the rendered prompt, so a change to it can affect caching even when your own text is untouched.

Either kind of decision can silently turn a healthy cache into a cost regression that looks like model behavior. A check at setup therefore doesn't cover later experiments. Re-verify caching after every model or effort decision, and after each step of a model × effort walk, the part of a cost search that moves between combinations of model and effort. Each time, confirm breakpoints, a static prefix and nonzero `cache_read_input_tokens`.